**GetWhys: a briefing on the Claude marketplace plugin**

GetWhys is one of the plugins listed in the Claude marketplace on claude.com. Its listing describes its purpose in a single sentence: "Ground marketing, sales, and go-to-market work in what real buyers said, using your GetWhys interviews, personas, and messaging frameworks." The word "your" in that sentence points to where the material comes from. The plugin draws on the interviews, personas and messaging frameworks that the user has in GetWhys.

Two components make up the plugin.

The first is a connector named Getwhys, spelled with a lowercase w, unlike the plugin's own name. It connects to api.getwhys.io.

The second is a skill named validate-gtm-output. GTM is the abbreviation for go-to-market. According to the skill's description, it grounds go-to-market work in four kinds of GetWhys material: real buyer interviews, personas, brand voice, and messaging frameworks. Brand voice appears in the skill's description as an addition to the three kinds named in the plugin's one-sentence summary.

The scope that the skill claims for itself is broad. Its description says to use it for "ANY GTM task or question", with the first word in capitals, and then names the areas that this covers: marketing, sales, product, or customer-facing work.